Long web pages can bring back more text than an agent needs, and the Claude Managed Agents beta lets you cap fetched content with `max_content_tokens`. Search results can be localized too, which is the job of `user_location`. An agent that should not use `web_search` or `web_fetch` at all can have that tool switched off with `enabled`. Each of these settings is written on the `configs` entry of the toolset.